**I'm doing a quarterly cleanup and need to know which Agent Skills our services actually sent to Claude. I figured the Skills API keeps that history for us.**

The Skills API doesn't currently offer usage analytics, so you can't pull those figures from it. To know which Skills are included in your requests, build the tracking into your own application: whenever a service sends a Claude API request with Skills attached, log which ones it included. If that logging wasn't in place last quarter, add it now so the data exists for the next cleanup. Meanwhile, user feedback and a fresh run of each Skill's evaluations can help you judge what to update or deprecate.